**Clearing ran, but some tool output is still there**

A developer enables automatic clearing of tool results on the Claude Messages API and notices that certain calls and their output never disappear, even though those calls completed long ago. If the survivors are async tool calls, this is the expected behavior. Context editing can be combined with async tools, but `clear_tool_uses_20250919` doesn't remove an async call or any result belonging to it, before or after the call's end.